Once a week, Ingrid's Java job pulls analytics reports for her organization and builds a slide. She keeps requesting pages until one comes back empty, and she stamps the slide with the time her job ran because she has nothing better to show how fresh the numbers are.

Version 2.74.0 of the Anthropic Java SDK, released on 2026-10-20, added two fields to analytics report pages that address those workarounds: `has_more` and `data_refreshed_at`. After upgrading, her job can read them from each page.

The same release made User Profiles generally available and added workspace rate-limit updates to the Admin API. Version 2.75.0 of the Java SDK came out the same day, 2026-10-20, and added organization webhook endpoints and user profile enforcement events. Going straight to 2.75.0 gives Ingrid both sets of changes.